Two branches with no commit in common give Claude Code nothing to diff against, and that can stop an ultrareview before any cloud session starts. The review, launched with `/code-review ultra` or `claude ultrareview`, covers the changes between your branch and a base branch, so it depends on `git merge-base` finding a shared commit. Unless Claude Code can fall back to reviewing all tracked files, which needs a verifiably complete clone with at least one branch, you get a refusal that names the base:

```text
Could not find merge-base with main.
```